"Want a stakeholder summary of the key changes?" is one offer Claude is told to make after reporting on a contract's history, and accepting it leads to the stakeholder-summary skill. Another, "Want a full playbook review of the current agreement as amended?", leads to vendor-agreement-review. The remaining offer is "Want me to trace another provision?" All three close a run of amendment-history, a skill in the commercial-legal plugin published in Anthropic's claude-for-legal GitHub repository.